`permissionPrompts: 'none'` in the TypeScript Agent SDK makes Claude Code deny the tool calls that would have prompted. This holds even when a `canUseTool` callback or an MCP prompt tool is also set. The value requires Claude Code v2.1.259 or later. `SDKPermissionDeniedMessage`, the `"permission_denied"` system event, reports these denials as well as the ones Claude Code decides on its own, though it skips denials decided on the `PreToolUse` hook path.

```typescript
import { query } from "@anthropic-ai/claude-agent-sdk";

for await (const message of query({
  prompt: "Hello",
  options: { permissionPrompts: "none" },
})) {
  console.log(message);
}
```